A bakery owner pauses at Google's consent screen, unsure whether adding Claude to her recipe-costing spreadsheet opens up her inbox.

Claude for Google Workspace (beta) needs two Google permissions. "Display and run third-party web content in prompts and sidebars inside Google applications" shows the sidebar. "View and manage documents, spreadsheets, or presentations that this application has been installed in" lets Claude read and edit the one file she opened it in. Google enforces that limit unless she or an admin grants the Sheets permission for native Google charts, which lets Claude read, change and delete any spreadsheet she can open, from Docs, Sheets, and Slides. The extension does not request access to Gmail, Calendar, contacts, other kinds of files in Drive, or the ability to make network requests from the file.